**Can we firewall off claude.ai once everyone is on our cloud provider?**

*Inference goes through our cloud provider now, and we push settings from the Enterprise Admin Console. So claude.ai and api.anthropic.com can be blocked outright, right?*

No. When the Enterprise Admin Console manages your Claude Desktop on 3P deployment (Claude Desktop on a third-party provider), you should not block claude.ai, api.anthropic.com, or the hcaptcha.com hosts as you wind down Claude Enterprise.

If your aim is to stop people from reaching other organizations or personal accounts from your network, use Tenant Restrictions. Limit claude.ai and api.anthropic.com to your own organizations that way, and make sure the new console organization's ID is in the allowed list.